**Q: Any reason not to run Claude Sonnet 5.5 at `max` effort for everything, and just switch off the up-front thinking when we need speed?**

There are two. First, at `xhigh` and `max` effort, Claude Sonnet 5.5 produces much longer thinking and much longer replies. Save those two levels for work where your own measurements show a quality gain.

Second, the combination you describe isn't available. The way to run Claude Sonnet 5.5 without up-front thinking is the `between_tools` thinking setting:

```json
"thinking": {"type": "between_tools"}
```

The Claude API accepts that setting only at `high` effort or below. At `xhigh` or `max`, the request returns a 400 error, so up-front thinking can't be turned off at those levels.